`self_hosted_resources_unsupported_error` is one of the values of `paused_reason.error.type` on a Claude Managed Agents deployment, the beta object that binds an agent to an environment and an optional schedule. It means the deployment configures `resources` (GitHub repositories, files or memory stores for each session), but the environment it runs in is self-hosted and cannot mount them. The value appears after a scheduled fire records a failed run that auto-pauses the deployment.

```json
"paused_reason": {
  "type": "error",
  "error": { "type": "self_hosted_resources_unsupported_error" }
}
```